A game studio's brand lead has two requests for the IT administrator. Only her small team should build and change the design foundations that everyone works from, and the social media crew wants to make brief animated clips with Claude that they can save as video files. The studio is on a Claude Enterprise plan, where custom roles set feature access for members whose role is "Custom."

Each request maps to its own capability. Design systems lets members create and edit design systems, so it goes in the brand team's role and stays off in the others. Motion lets members make short motion pieces that play in place and export as video, so it goes in the social crew's role. Both are toggled in Organization settings > Roles, and a member gets a capability if any of their custom roles grants it.